**Checking the rate limits of one workspace**

To find out which rate limits a particular workspace has, an administrator adds `/rate_limits` to that workspace's path in the Claude API and sends a `GET` request. The full call is `GET /v1/organizations/workspaces/{workspace_id}/rate_limits`, where `workspace_id` identifies the workspace in question. Among the Claude API's Organization endpoints, this one carries the name List Workspace Rate Limits.